**`CLAUDE_CODE_DISABLE_NONESSENTIAL_TRAFFIC` and OTEL proxy support in 2.0.17**

`CLAUDE_CODE_DISABLE_NONESSENTIAL_TRAFFIC` gained an extra effect in Claude Code 2.0.17: from that version on, it disables the fetching of release notes. The same version of Anthropic's terminal coding tool changed OTEL (OpenTelemetry) handling as well, adding support for two proxy variables:

```
HTTP_PROXY
HTTPS_PROXY
```